A developer tries to pull a state Medicaid agency's manuals page from the command line and gets a 403 error in return. The authors of the fraud-detection skill in Anthropic's healthcare plugin (anthropics/healthcare) anticipated this: their crawl instructions in `state-policy/CRAWL.md` note that curl often gets 403s on state sites. For that reason, the crawl reads each state's index page through a browser. Claude opens the index URL in Chrome with `mcp__claude-in-chrome__navigate` and then reads the page with `get_page_text`. From that text it identifies the policy and billing-guideline documents whose links go into the state's `<state>.json` config file.